Someone has to supply the driver that operates the browser or desktop when Claude works through the beta toolsets in Anthropic's Python and TypeScript SDKs, and published options exist. Using one on a non-throwaway browser still requires a URL policy, plus a profile with no sign-in to accounts whose data or actions Claude shouldn't have. For the browser toolset, the publishers are Browser Use, Browserbase with its Stagehand driver, and E2B. For the computer toolset, they are Daytona and E2B.